Lucia, an events coordinator, connects her planning folder to Cowork in the Claude Desktop app. Since last week's IT rollout, every save fails: Claude says the write is blocked because the location is protected or lies outside the connected folder, although the folder is the one she picked.

The cause is a Claude Code managed setting, `allowManagedPermissionRulesOnly`. Cowork sessions run on Claude Code, with allow rules that Cowork supplies for their working folders, such as the folder a user connects. Once an administrator sets that key, file edits in those folders lose their pre-approval. In a Cowork session that asks before edits, Cowork can't show the permission prompt, so Claude reports each write as blocked and gives one of those two reasons.

The fix belongs to her administrator, who adds allow rules for the connected folders to the managed source Claude Code selects on her machine.